When an extended thinking request to the Claude API fails with a 400, compare two numbers. The thinking budget has to be strictly smaller than `max_tokens`, and equality fails too:

```text
budget_tokens >= max_tokens  -> 400 invalid_request_error
```

On models that still accept a thinking budget, lower `budget_tokens` or raise `max_tokens` within the model's limit. Models including Opus 4.8 and Claude Sonnet 5.6 reject `thinking: {type: "enabled", budget_tokens: N}` entirely.